**An employee just left their laptop on a train. I don't want to delete their Claude Enterprise membership, only kill their logged-in sessions. Possible?**

That is what `POST /v1/organizations/users/{user_id}/sign_out` does. This Claude Enterprise Admin API endpoint signs the member out of Claude on every browser and device while leaving them in the organization. You need an Enterprise Admin API key with the `write:members` scope.

A lost or stolen device like this laptop is one intended use. It also fits a security incident, or the period when you are investigating an account and haven't yet decided whether to remove the member.

The endpoint is in beta, so raw HTTP requests must carry the header `anthropic-beta: admin-user-sign-out-2026-10-08`.